**Someone else's result, or no thread left to answer**

Before executing a pending custom tool call in Claude Managed Agents, look at what the session already shows for it. If a result is there and your client wasn't its sender, leave the tool alone. Do the same if the thread that made the call has terminated. The rule holds whether you have just approved the call or have just reconnected to a paused session. In both situations these signs identify a closed call, and closed calls are skipped.